Access Transparency on Claude Platform generates `anthropic_access` events when Anthropic personnel view covered content, but some first-party surfaces fall outside it. The Message Batches API and the Files API on `api.anthropic.com` are not covered, which matches their treatment under zero data retention (ZDR). The Playground in the Claude Console is not covered either.